**Running the Managed Agents database on Azure or behind a pooler**

A pooler you never installed can still affect your upgrade to self-hosted Claude Managed Agents 0.20.0, as with the one built into Azure. The stakes are sessions that end permanently, and the remedy, changing the way servers connect, has to come before the upgrade. A failed server start is a different risk, tied to certain forms of hand-written connection strings. The pooler setup to look for is PgBouncer in transaction mode.